A consumer clinic director wants students to write client letters themselves but is content to have file memos produced quickly. He also leaves in May and wants his successor to understand the reasoning.

The Pedagogy posture section of a guide written by `/legal-clinic:build-guide` (legal-clinic plugin, Anthropic's claude-for-legal repository) records both things. The posture sets how much the skill does versus the student. Under `assist` the skill produces work product, under `guide` it produces structure that students fill in, and under `teach` students draft. The section sets a default and optional per-document overrides:

```markdown
`pedagogy_posture_default: [assist | guide | teach]`

- `pedagogy_posture_client_letter: [assist | guide | teach]`
- `pedagogy_posture_memo: [assist | guide | teach]`
- `pedagogy_posture_draft: [assist | guide | teach]`
```

A **Rationale** line follows, with one or two sentences from the supervisor on why this posture was chosen. It helps next semester's supervising attorney understand the choice.